**Q: The control owner told me she does the review every month, so I wrote "Per discussion with" and her name in the workpaper. That should be enough, shouldn't it?**

Not on its own. The audit-support skill in Anthropic's finance plugin treats a "Per discussion with [name]" note as insufficient SOX testing evidence when it has no corroborating documentation. Verbal confirmations alone are insufficient too, and the skill says that they must be corroborated. Three more items are on its insufficient list: undated documents, evidence without an identifiable performer or approver, and generic system reports without date/time stamps. When gathering support for the control owner's statement, check that the documents avoid those three gaps as well, since an undated sign-off would also fall short.